The Safety Cases API isn't available on Claude Models on Google Cloud (Google managed), where a platform using Enterprise Frontier Safeguards (EFS, in beta) reads Safety Cases, the findings of possible misuse, from its bucket and saves response files there. Two more details set this apart from Claude Platform. Bucket paths have no organization ID in them, as in `gs://YOUR_BUCKET/review-cases/` and `gs://YOUR_BUCKET/review-responses/CASE_ID.json`. A Safety Case's ID is a UUID, and it doesn't begin with `rvc_`.